**Q: There's a paragraph under my draft from Anthropic's litigation-legal plugin saying not to send it unreviewed. That's part of the letter the other side will read, isn't it?**

It isn't. The `/demand-draft` skill calls that paragraph the "send gate". It is appended to the in-chat draft and to any internal preview, set apart from the body, and it is addressed to the reviewer. It is not letter text, and it is stripped before the letter goes out.

The note opens with "This is a draft demand letter for attorney review, not a letter ready to send." It goes on to say that a licensed attorney reviews, edits and takes professional responsibility before sending, and it closes with "Do not send this draft unreviewed."